Session outputs are the mechanism that delivers outcome artifacts in Claude Managed Agents (beta); outcomes, which are rubric-graded goals, use the same route as other sessions. The agent writes its files to `/mnt/session/outputs/`. Once the session is idle, the client fetches them through the Files API with `scope_id=session.id`, and `files.list` needs the `managed-agents-2026-04-01` header for that argument. Self-hosted sandboxes are the exception, as they have no `/mnt/session/outputs/` directory.